**The declared use case in the Binder Gauntlet guide**

Binder Gauntlet is a guide in Anthropic's GitHub repository anthropics/life-sciences for designing and checking de novo miniprotein binders. Among its files is `binder-gauntlet/DECLARED-USE-CASE.md`, a template statement titled "computational design and in-silico screening of protein binders". A declared use case is an organisation's written description of the work it will do under the program that grants it model access. According to the file, the program reviews an organisation's traffic against that description. The wording therefore has to be accurate for whoever adopts it: the organisation adapts the bracketed parts and does not widen the statement to cover work it is not doing.

The template declares computational design and in-silico screening of de novo protein binders against named targets in the organisation's discovery portfolio. Two category names accompany it, both taken from the program's published list: "Drug and countermeasure discovery and preclinical support" and "Bioinformatics, computational biology, and research data infrastructure".

The users it describes are named protein engineers, computational biologists and structural biologists. Working from Claude Code, they use the program's model to drive open-source protein-design and structure-prediction software on compute that their organisation controls. Sessions are interactive, while the GPU steps run as batch jobs. For the compute itself the template brackets three options: a Kubernetes cluster with GPU nodes in the organisation's own tenant, an on-premises Slurm cluster, or GPU workstations.

The guide expects this use case to fall under the program's Standard Use grant, and points out that the program's launch post names basic science and R&D among the areas Standard Use is designed for. That expectation does not settle scope, which is decided by the use case the organisation declared and had approved. An organisation unsure which category to file under is told to ask its program contact.